The warehouse-robotics team had its alert handler doing everything inside the incoming request: it logged Anthropic's notice about a storage bucket, looked things up, and only then replied. The developer rewriting it wants the right order of steps.

These notices are organization webhook events, a beta feature on the Claude API. `external_storage.failed` and `external_storage.recovered` concern buckets used as customer-owned storage, which the Admin API calls External Storage. For either event, the handler returns `2xx` first, within 5 seconds. Afterward it fetches the bucket, taking the ID from the event's `data.id`, which starts with `estrg_`:

```
GET /v1/organizations/external_storage/estrg_01SDCCSbTxrXDpWc1phhtcfK
anthropic-beta: efs-2026-10-01
```

The request authenticates with an Admin API key or an `org:admin` token, and it needs the `anthropic-beta: efs-2026-10-01` header. The event itself doesn't say why the bucket failed.